The awaited method `client.Messages.Create` is how the Anthropic C# SDK sends a request, and its argument is a `MessageCreateParams` object. The Claude API quickstart sets three properties on that object. `Model` gets `Model.ClaudeOpus5_6`, `MaxTokens` gets `1000`, and `Messages` gets a bracketed list containing a single `UserMessageParam` whose `Content` is the question.

```csharp
using Anthropic;
using Anthropic.Models.Messages;

var client = new AnthropicClient();

var message = await client.Messages.Create(new MessageCreateParams
{
    Model = Model.ClaudeOpus5_6,
    MaxTokens = 1000,
    Messages =
    [
        new UserMessageParam
        {
            Content = "How do wind turbines generate power?",
        },
    ],
});
```